**Worked example: how Doppel's parts relate during one campaign**

Consider a hypothetical business that uses Doppel, the Claude-powered social engineering defense platform. It is targeted by a single attacker, and the signs arrive separately: a phishing email in one employee's inbox, and an impersonation of the company's brand on another channel. The steps below apply the claims in Doppel's Claude Marketplace listing to this case.

1. **The signals are connected.** Viewed alone, the email and the impersonation are isolated signals. Doppel's Threat Intelligence is described as linking such signals into a single campaign, which gives the business a full picture of the attacks targeting it and intelligence it can use to strengthen its defenses.

2. **Each defense has its own job.** The listing assigns distinct roles to three defenses. Email Security defends the inbox, where the phishing message was aimed. Digital Risk Protection dismantles attacker infrastructure. Human Risk Management hardens the people and agents that the attacker is targeting, such as the employee in this case.

3. **What one defense sees benefits the others.** Digital Risk Protection, Email Security, and Human Risk Management all share one Superintelligence Layer. Doppel's claim is that a threat seen anywhere strengthens defenses everywhere, so a threat noticed in the inbox would not improve email defense alone.

The outcome that the listing attributes to this shared design is that the social engineering attack chain is broken before phishing becomes a breach.